**Two workloads, opposite priorities**

*Our app has a nightly summarization run where cost is everything, and a chat feature where waiting hurts. Both use Claude Opus 5.5. Are we stuck at one price point?*

No. The base rate for Claude Opus 5.5 is $4 per million input tokens and $20 per million output tokens, and two options move it in opposite directions.

For the nightly run, use the Batch API. It discounts both input and output by 50%, which works out to $2 and $10 per million tokens.

For the chat feature, look at fast mode. It gives faster output from Claude Opus 5.5 in exchange for premium pricing, so expect that traffic to cost more than it does at the base rate.